**Questions and answers: the incident.io connector for Claude**

**Where is the connector found?**
It appears in the Claude marketplace on claude.com, where the incident.io listing carries an "Add to Claude" option.

**What is it for?**
Its purpose, as the listing puts it, is to "Manage your full incident.io workspace from one place." Users see and manage incident.io from Claude and do not need to switch tools.

**Which tools relate to alerts?**
The listing names four: `alert_list`, `alert_show`, `alert_source_list` and `alert_stats`. Alert noise is also one of the subjects that the listing says the connector can analyze across an organization, alongside incident trends and escalation response rates.

**Which tools carry the incident prefix?**
Two are listed, `incident_create` and `incident_list`. The listing's description says that users can declare incidents and triage them.

**Does it cover on-call work as well as incidents?**
According to the listing, it does. Users can ack pages, meaning acknowledge them, and can check who is on call. Tracking follow-ups is named in the same group of tasks.

**How do the alert and incident families compare in size?**
The alert family has twice as many listed tools as the incident family, four against two. Both include a tool ending in `_list`, while the alert family also has `_show` and `_stats` tools and the incident family has a `_create` tool.